An Enterprise Admin API key that has the `read:project_tags` scope can list the project tag keys of an organization exactly as they're stored. That stored spelling matters for the Usage and Cost Analytics API, whose project tag reports are in beta under the header `analytics-usage-cost-2026-08-24`: report rows show each key as stored, not as the request spelled it, and code reads a row's tag value by that key.